**Q: The StackHawk API plugin for Claude ships with a skill just called "api", right? And saying "security posture" is one way to trigger it?**

Yes on both counts. The StackHawk API plugin in the Claude marketplace includes a skill named `api`, and "security posture" is among its listed trigger phrases, the wordings that indicate the skill should be used. Another listed trigger is "stackhawk api". The skill's description says it is meant for cases where a user or an agent needs to query the StackHawk platform for security reporting, findings analysis, or app management, so it applies to requests from a person as well as to an agent's own needs.